**`predefined_agents` and the list price check**

`predefined_agents` (`predefinedAgents` in Java and PHP, `PredefinedAgents` in C# and Go) is the list of agents under `subagents` or `workflows` in Claude Managed Agents (beta). When a session is created with a budget, every agent in that list must use a model with a public list price. The same holds for the session's own agent and for the advisor in the agent's multiagent configuration. If any of them fails the check, creation is rejected with a 400 error stating that no list price is available for the model.